An antibody team lead is about to discard a candidate because a prediction screen gave it a very low score, and a colleague asks whether low scores always mean no binding.

Binder Gauntlet's back-test against PD-L1 (`backtests.md` in Anthropic's anthropics/life-sciences repository) shows they do not. Three known PD-L1 binders scored near zero on "all three", the mean ipSAE interface confidence of fast ESMFold2, full ESMFold2 and Protenix. The single-domain antibody KN035 scored 0.10. Atezolizumab's variable region (Fv), built as a single chain, scored 0.05 in heavy–linker–light order and 0.07 in light–linker–heavy order; durvalumab's Fv scored 0.08 and 0.01 in the same orders. The page reads these misses as a patchy blind spot of the screen for antibody-loop interfaces, not news about the antibodies.